**Q: I've worked with both form workflows in the anthropics/skills pdf skill and the y values seem flipped between them. Why?**

The skill uses two vertical conventions, one in each workflow. For fillable forms, `extract_form_field_info.py` reports each `rect` bounding box as [left, bottom, right, top] with y=0 at the bottom of the page. For non-fillable forms handled with Approach A (Structure-Based Coordinates), Claude works from form_structure.json, produced by `extract_form_structure.py`, and there y=0 is at the top of the page, with y increasing downward. The skill's FORMS.md calls both of them PDF coordinates, so the origin depends on which script produced the numbers.